Finding search terms and ad groups that spend money without converting is one job that Windsor.ai's Claude plugin is designed for. Others are comparing campaigns and checking Quality Score, impression share and budget pacing. Its search-ad tools include a wasted spend report, a search terms report and reports for each platform. This plugin is listed in the Claude marketplace as Windsor.ai for Search Ads.